**What happens to a session about medical leave in a smart report?**

When a team member talks with Claude about medical leave or pregnancy and that session is sampled for a smart report, no summary of it appears once Claude identifies the subject. Sessions about therapy, medication, substance use, and mental or physical health get the same aggregate-only treatment. Report creators also can't pose custom questions on these subjects. In smart reports on Claude Enterprise plans, all of them belong to the restricted topic called health and medical.